**Porting guide: Claude Managed Agents thread calls from Python to Go**

A team is rewriting a Python service in Go. The service inspects multiagent sessions in Claude Managed Agents (beta), where each subagent's events form a stream called a session thread. Five operations cover threads, and each has a counterpart in the Go SDK.

| Task | Python (`client.beta.`) | Go (`client.Beta.`) |
| --- | --- | --- |
| Enumerate threads | `sessions.threads.list` | `Sessions.Threads.List` |
| Fetch one thread | `sessions.threads.retrieve` | `Sessions.Threads.Get` |
| Read past events | `sessions.threads.events.list` | `Sessions.Threads.Events.List` |
| Stream events | `sessions.threads.events.stream` | `Sessions.Threads.Events.StreamEvents` |
| Archive | `sessions.threads.archive` | `Sessions.Threads.Archive` |

Two names change by more than capitalization: `retrieve` becomes `Get`, and `stream` becomes `StreamEvents`.

Both languages drive the same HTTP endpoints, which helps when comparing traffic from the old and new services. All paths start with `/v1/sessions/{session_id}`:

- `GET /threads` (ListThreads) is paginated, so the Go code has to keep the pagination handling.
- `GET /threads/{thread_id}` (GetThread) supplies the fields that the service reports: the `agent` snapshot, `status`, `parent_thread_id`, `stats` and `usage`.
- `GET /threads/{thread_id}/events` (ListThreadEvents) is the paginated history of a single thread.
- `GET /threads/{thread_id}/stream` (StreamThreadEvents) is the server-sent events (SSE) stream for that thread.
- `POST /threads/{thread_id}/archive` (ArchiveThread) archives the thread. It is the only `POST` among the five, and it needs both the session ID and the thread ID.

Any request that the service builds by hand must include `anthropic-beta: managed-agents-2026-04-01`, along with an `anthropic-version` header and an API key.